**Once all the individual case memos are written, does the legal-clinic handoff skill produce anything for the semester as a whole?**

Yes. The `/semester-handoff` skill, part of the legal-clinic plugin in Anthropic's claude-for-legal repository, writes a cohort summary as the step that follows the per-case handoff memos. The file goes here:

```
~/.claude/plugins/config/claude-for-legal/legal-clinic/handoffs/[semester]/_summary.md
```

That is the same semester folder that holds the individual memos, each named `[case_id].md`. A per-case memo tells one incoming law student about one case, while `_summary.md` covers the departing cohort's whole handoff in a single document.